**Each of my Claude API requests has the same long manual plus some case-specific details. Can they share a cache, and does order matter?**

They can, and order decides it. Prompt caching matches on the prefix, so put the stable manual first, set the breakpoint (the `cache_control` marker) on that block, and append the case details as a second block with no marker. In the Python SDK:

```python
system=[
    {"type": "text", "text": MANUAL, "cache_control": {"type": "ephemeral"}},
    {"type": "text", "text": intake_packet(cid)},
]
```

`intake_packet(cid)` is your own function returning the per-request text. The manual is written on the first request and read on the following ones, while the suffix stays uncached. If the variable text leads instead, the bytes differ from the very start of the system block, and every request pays a new cache write.